A junior accountant is bringing his company's wallets into Tres Finance for the first time. Asked whether he wants everything or just the current holdings, he can't decide and leans toward the faster option.

The `tres-data-collection-commit` skill in the TRES Finance plugin for Claude Code has guidance for this case. When the user is unsure, it tells Claude to recommend full data collection as the default for first-time onboarding. The reason is that balances-only mode skips transactions, so the ledger will be empty even after the commit (Tres Finance's on-chain data collection run) succeeds.

Full data collection is slower, but it gathers all transactions along with current balances and produces a complete ledger. Choosing it sets the GraphQL parameter `balancesOnly` to `false`.